**My team works in several languages. Someone told me ChatAndBuild handles dozens of them and turns out real code every day. True?**

Yes, according to Anthropic's case study. It reports that ChatAndBuild, the no-code AI app development platform, used Claude to help its users build 100+ AI applications daily across 40+ languages. The case study describes the output as production-quality code generation, with users stating their requirements in natural language. Both numbers are given as floors, meaning more than 100 applications a day and more than 40 languages, and they come from the company's customer story on claude.com.